# Design note: storing Artifact records from the Claude Compliance API

This note covers a local table filled from `GET /v1/compliance/apps/code/artifacts`. Several fields look interchangeable and are not.

**Ownership.** Group by `owner_user_id`, and treat the `user` object (`id`, `email_address`) as optional detail. Once set, `owner_user_id` persists after the owner's account is deleted or the owner leaves every organization under the parent. `user` becomes null when the account is deleted or when the owner no longer belongs to an organization that the key may read. Both fields are null when an agent session published the Artifact, so both columns must be nullable.

**Titles.** Keep the top-level `name` apart from `versions[].name`. The first is the Artifact's current title. It may be a default title if nobody chose one, or null if none is recorded, and it is never replaced by a version identifier. It is available even when `versions` is empty. The second is the title at one version, and it does fall back to the version identifier when an older title is no longer retained. The current title may also disagree with the published version's title or with the first heading in an exported Claude Doc.

**Versions.** The `versions` array supplies `id`, `created_at` and `name` for up to roughly 20 of the latest published versions, and older ones are not retained. It contains no content. Fetch that with `GET /v1/compliance/apps/code/artifacts/{artifact_id}/versions/{version_id}`.

**Served version.** Do not assume that the newest version is the one readers see. `published_version_id` points to the version pinned for non-owner readers when the owner has pinned one, and to the owner's latest otherwise. A value in this field does not prove sharing. With `read_mode` set to `owner`, nobody else renders anything, and the field shows what would be served if access were widened.